An IT administrator, Grace, has been emailing developers a list of approved hosts and asking them not to add their own to Claude Code's sandbox configuration. She wants the list enforced rather than requested.

The key for this is `sandbox.network.allowManagedDomainsOnly`, a Boolean that defaults to `false` and can be set only in managed settings, the configuration an organization deploys. When it is `true`, the sandbox honors only managed allow entries, such as `allowedDomains` and `WebFetch(domain:...)` allow rules, and blocks a non-allowed domain automatically.

```json
{
  "sandbox": {
    "network": {
      "allowManagedDomainsOnly": true
    }
  }
}
```

She pairs it with her approved hosts in managed `allowedDomains`. There is one boundary to note: by default the `WebFetch` tool itself doesn't read this key, so its own permission rules still decide what it can fetch.